Picture a product team inside a large company that needs Claude through Amazon Bedrock's `bedrock-runtime` endpoint, but has no wish to administer IAM roles, account-level permissions or AWS credentials. Bedrock offers a second way to authenticate that is useful in this kind of corporate setting. In place of AWS credentials, the team's requests present a token, and the method is called bearer token authentication.